`stop_reason.type` on a `session.status_idle` event decides whether a Claude Managed Agents event loop may finish. The value `"requires_action"` means the session is waiting on the client, so the turn isn't over and the loop has to continue reading. Every other stop reason allows the loop to exit. The TypeScript check, inside a loop labeled `loop`:

```typescript
case "session.status_idle":
  if (event.stop_reason.type !== "requires_action") {
    break loop;
  }
  break;
```